Kwame inherited a Model Context Protocol (MCP) server for a library catalog and has one afternoon to check whether it breaks a newer rule about when servers may ask clients for input or model help.

The rule is SEP-2260, a Final MCP proposal created 2026-02-16, which requires `roots/list`, `sampling/createMessage` and `elicitation/create` requests to be associated with an originating client request. Its guidance for server implementers says no changes are required when a server uses server-to-client requests only within tool handlers, only within resource or prompt handlers, or synchronously as part of processing a client request. Kwame searches the code and finds each such request sitting in a tool handler or a prompt handler. By SEP-2260's criteria, his server can stay as it is. SEP-2260 is a record of the accepted design, so the current MCP specification governs anything changed later.